**Can I treat SEP-1330 as the current rules for enum fields in MCP elicitation?**

No. SEP-1330, titled "Elicitation Enum Schema Improvements and Standards Compliance", is a Model Context Protocol (MCP) proposal on the Standards Track. Its author, chughtapan, created it on 2025-08-11, and its status is Final. That status means the document is kept as a historical record of the design in the form that was accepted. Protocol changes made after finalization do not appear in it. Read SEP-1330 to understand why the enum schemas were designed the way they were, and check the current MCP specification and its changelog for the requirements that your client or server has to meet.